**Q: What does a basic PNG or SVG script look like with the claude-tag-data-viz graphing skill?**

The graphing skill in Anthropic's claude-tag-data-viz plugin gives this pattern, in which chartkit (the skill's kit of chart primitives) is imported as `ck` and `/path/to/graphing/scripts` stands for the real absolute path:

```python
import sys
sys.path.insert(0, "/path/to/graphing/scripts")
import chartkit as ck
import matplotlib.pyplot as plt

c = ck.theme()
fig, ax = plt.subplots(figsize=(10, 5))
# ...plain matplotlib against the data, using c.accent, c.secondary, ck.palette(...)
ck.finish(ax, title="What the chart shows", subtitle="scope or time range",
          source="source: where the data came from, date")
print(ck.save(fig, "out/report", formats=("png", "svg")))
```

`ck.theme()` resolves the colors, ordinary matplotlib code draws the data with `c.accent`, `c.secondary` or `ck.palette(...)`, `ck.finish` adds the title, subtitle and caption, and `ck.save` writes both formats.